**Irrigation planner: chatty on one field, silent on thirty**

Growers use a planning agent on Claude Opus 5.6 that reads soil sensors and weather feeds through tools. For a single field, the dashboard fills with short notes about what the agent is checking. For a whole farm, run with effort turned up, the notes become sparse, and the developer suspects a rendering bug.

Those notes are progress updates, a beta feature on Claude Platform: short remarks Claude writes before tool calls, returned with `display: "updates"` and the `thinking-display-updates-2026-08-18` beta. Two conditions make supported models such as Claude Opus 5.6 write fewer of them: a higher effort setting and a long chain of tool calls. The whole-farm run has both. Each tool call has at most 1 update, and Claude can skip any. To get more, request updates in the system prompt, or follow the example "Reminding a quiet agent to send progress updates".